"Create tag" is where an Owner defines a new project tag in Claude, a beta feature on Enterprise plans for reporting spend by cost code. The Owner enters a name such as `cost_code`, which is lowercase with no spaces and can't be changed later. Under Allowed values, the choice is "Predefined values only" or "Any value." The optional "Required" toggle makes users set a value on new projects, and "Continue" finishes the steps. All users in the organization can see tag names and values, so sensitive information should stay out of them.